**`added_as_context: true` in remote session transcripts**

`added_as_context: true` accompanies a withheld `text` block in a transcript from Anthropic's Compliance API. It applies to remote sessions, which are Cowork sessions that run in Anthropic-managed cloud environments, as retrieved by this request:

```
GET /v1/compliance/apps/sessions/remote/{claude_remote_session_id}/messages
```

Claude's apps add some notes for the assistant to a user's message without showing them to the user. Some of these notes are withheld, and such a block is returned empty with `added_as_context: true`. Other added text is returned in full.